A "proximate objective" is a career goal that is genuinely within a person's control. Setting one, and beginning to plan it using a simple framework, is one of three learning goals for a webinar dated October 13, 2026. The other two are separating feedback worth acting on from feedback to set aside, so as to get more out of it, and recognizing the signals that the time has come to move on. The claude.com listing for this session titles it "DRI-ing Your Career," where DRI means Directly Responsible Individual, and notes that its views are the speakers' own and not Anthropic's.